To measure how quickly text starts appearing, the developer of an online furniture shop's chat helper wrote a nightly job. It pulls each session's history and searches for the partial-text events, and it finds none.

The helper runs on Claude Managed Agents (beta, header `managed-agents-2026-04-01`), where the live preview is made of two event types: `event_start`, which announces an upcoming event's type and `id`, and `event_delta`, which carries incremental text. Neither is ever persisted. They exist only on the live stream, so they are absent from the session's event history (`GET /v1/sessions/{session_id}/events`) and from every session thread's event history.

A job that reads history afterward can work with buffered events such as `agent.message`, the complete reply emitted once the model request finishes. Anything about the fragments themselves has to be noted by the client while it reads a stream that opted in with `event_deltas[]`.